In the catalog refresh of the `seo-ai-visibility` skill, part of Anthropic's Small Business plugin, a rewritten product description has three parts in a fixed order. The first sentence says what the product is and who it is for. Specifics come next: dimensions, compatibility, what is in the box and how long it lasts. The description finishes with anything that genuinely distinguishes the product. The skill's example begins "MERV 13 pleated filter for standard 20x25x1 furnace and AC returns."